Two to three sentences is the ceiling for a paragraph in a Slack announcement, and any list of items or action steps belongs in bullet points. These two formatting rules come from the composing step of `draft-announcement`, the command in the partner-built Slack plugin (anthropics/knowledge-work-plugins repository) that has Claude write an announcement and save it in Slack as a draft.